A grant-writing assistant lets users step through past agent runs. To support going back, the developer saves every cursor seen so far in a stack in the browser.

For Claude Managed Agents sessions, the Claude API supplies the backward cursor itself. `GET /v1/sessions`, part of the beta Sessions API, returns a `prev_page` response field holding the cursor for the previous page. Its value is `null` on the first page, which tells the interface to disable the back control. Passing either a `next_page` or a `prev_page` value as the `page` query parameter fetches the adjacent page:

```
GET /v1/sessions?page=<prev_page value>
GET /v1/sessions?page=<next_page value>
```

The first request moves back one page and the second moves forward. Only `GET /v1/sessions` returns `prev_page`, so the developer can retire the stack for sessions but shouldn't expect the field from other list endpoints.